Stop, warn or print: a terminal script following a Claude Managed Agents session (beta) through Anthropic's `ant` CLI needs only those reactions. It stops when the session goes idle or is terminated (`session.status_idle|session.status_terminated`, then `break`). It warns on `session.error` by showing `.err // "unknown"` but does not exit, since a retry may follow. It prints the agent's words on `agent.message` using `.text // empty`. The `.err` and `.text` fields come from the stream's `--transform`. All three reactions live in one `case` statement keyed on `jq -r .type`.